**Q: My test session on a Claude Code self-hosted environment failed to start with a git error, so I'd rather try a different repo. Can I leave the failed session where it is?**

A: No, clear it out first. While the failed session remains, the runner, the process on your host that executes sessions, can pick it up instead of your new one. Work in this order:

1. Archive or delete the failed session.
2. Start the runner again with your `claude self-hosted-runner` command.
3. Start a new session at claude.ai/code with the other repository.

Choose a public repository or one the host can clone by its HTTPS URL without a credential prompt. Self-hosted environments are in public beta on Team and Enterprise plans.